**Q: If the Claude API features I already use qualify for zero data retention or HIPAA coverage, does turning on programmatic tool calling inherit that status?**

Don't assume it does. Programmatic tool calling, the feature where Claude writes code that invokes your tools inside a code execution container, has its own data-handling status, and that status is "Not eligible" for zero data retention (ZDR) and "Not eligible" for HIPAA. A workload that depends on either arrangement cannot rely on this feature. On the retention side, the feature runs on code execution containers, whose data is kept for up to 30 days. These terms apply to `/v1/messages` requests made with the `code_execution` tool.